Start Claude Code in a folder, and instruction files in the directories above that folder are read right at launch, while those in its subfolders wait until they are needed. Position relative to the working directory decides which timing applies: up the hierarchy means at launch, down in a subdirectory means on demand. The rule covers both CLAUDE.md and CLAUDE.local.md files.